**Q: Which program categories does the Binder Gauntlet use case template file under?**

It names two: "Drug and countermeasure discovery and preclinical support" and "Bioinformatics, computational biology, and research data infrastructure". The Binder Gauntlet guide, in Anthropic's anthropics/life-sciences repository on GitHub, says these are the published category names of the program that reviews an organisation's traffic against its declared use case, meaning its statement of intended work. Both names appear in parentheses in the template's headline sentence. The activity declared under them is computational design and in-silico (computer-based) screening of de novo protein binders, which are binders designed from scratch, against named targets in the organisation's discovery portfolio.